Ingrid built a local tool server that Claude Code starts as a subprocess, and it tags each record with the session it belongs to. After she picks up yesterday's conversation, the server's tags sometimes disagree with the IDs her shell scripts log.

Her server is a stdio MCP server, and it reads `CLAUDE_CODE_SESSION_ID`, which Claude Code sets automatically. An MCP server subprocess retains the ID it was spawned with, whereas Bash, PowerShell, and hooks get an updated value on `/clear`.

The way she resumes also matters. With `--continue`, or `--resume` without an explicit ID, the server may receive the initial startup ID instead of the resumed one. With an explicit ID, it receives the resumed ID, matching hooks and Bash:

```bash
claude --resume <session-id>
```